**Q: How do I reach outside LLM providers from Domino, and does the Domino Data Lab plugin for Claude help?**

The Domino Data Lab plugin in the Claude marketplace has a component for this, called domino-ai-gateway. It covers accessing external LLM providers through Domino AI Gateway. The plugin's listing describes that gateway as "a secure proxy with centralized API key management, usage monitoring, and compliance", so by that description access to providers goes through a proxy where API keys are managed centrally and usage is monitored. Supported providers include OpenAI, AWS Bedrock, Azure OpenAI, and Anthropic.